**Data that can outlast a Claude Tag channel removal**

Channel removal in the beta Claude Tag API (Claude Enterprise organizations only) doesn't guarantee that all of a Slack channel's data is gone. Data that can remain includes:

- Some sessions that were restarted or expired, and their transcripts
- Artifacts that a person now owns, or that were published before the channel got its current ID
- Workspace notes that Claude saved from the channel
- Files on the organization's self-hosted runners
- The memory and other data of a channel shared across an Enterprise Grid